Wei, a mobile developer, wrapped every fake answer in his Claude Code mod's test in `{ value }`, including the ones for the start and end of a turn and for a submitted prompt. Those need a different shape.

In a test run with `claude plugin test`, a stub is a function registered with `on` that answers in Claude Code's place. A stub for one of Claude Code's events returns the event's own result, with no `value` wrapper, and `$.prompt.fill` takes its event's result too:

```typescript
on('turn.start', ($, e) => ({ turnId: e.turnId }))
on('prompt.submit', ($, e) => ({ text: e.text }))
on('prompt.fill', () => ({ isFilled: true }))
on('turn.complete', () => ({ text: '' }))
```

To run his end-of-turn hook, Wei fires `turn.complete` through `$`, the test's stand-in for Claude Code, filling in his own `turnId` and `answer`:

```typescript
await $.turn.complete({ turnId: 't', reason: 'answer', answer: 'ok', durationMs: 0, isAborted: false })
```